Kenji is piloting Claude Desktop on his own test machine before his university lab rolls it out. He wrote the settings by hand in the local configuration file and deployed nothing else to the device. He left the list of permitted hosts out, reasoning that a missing list must be the strictest option for shell commands in Code sessions.

That reasoning can fail here. Claude Desktop limits shell commands in Code sessions with a network sandbox and a filesystem sandbox, and `allowedEgressHosts` is the setting that lists the permitted hosts. When the local configuration file is the device's only configuration, an unset `allowedEgressHosts` can leave both sandboxes off. The same can happen when the setting is present but every one of its entries is an object.

Before he trusts his pilot, Kenji checks his file for both cases: the missing key, and a list made up entirely of object entries.